**Q: Writing tests for our Claude Tag provisioning code. If I send each change twice, should I assert the same status both times?**

Assert on the resource's state instead. In the Claude Tag API (beta, Claude Enterprise only), repeating a change leaves the resource as the first request left it, but the second status depends on the operation:

| Repeated request | Second response |
| --- | --- |
| Attach a Bundle | `200` with the existing Bundle target |
| Add the same credential | `409`, `credential_already_exists` |
| Add the same domain entry | `409`, `domain_already_exists` |
| `DELETE` | `404`, since the resource is already gone |

Neither `409` case adds a duplicate. Keep Bundle creation out of this test, because sending that request twice produces two Bundles.